A recurring calendar reminder reading "look in both buckets" is the only monitoring that a pottery-supply catalog assistant has. The company serves Claude to craft retailers from Google Cloud, and the reminder gets snoozed.

Enterprise Frontier Safeguards (EFS), a beta that Google Cloud labels Preview, has platforms set up Pub/Sub notifications so that they don't miss a Safety Case to review or a Safety Notice. Enable Pub/Sub in the bucket's project, then create two `OBJECT_FINALIZE` notifications, one per object prefix, both publishing to the `efs-cases` topic:

```bash
gcloud services enable pubsub.googleapis.com --project=BUCKET_PROJECT_ID

gcloud storage buckets notifications create gs://YOUR_BUCKET \
  --topic=efs-cases --event-types=OBJECT_FINALIZE \
  --object-prefix=review-cases/ --project=BUCKET_PROJECT_ID

gcloud storage buckets notifications create gs://YOUR_BUCKET \
  --topic=efs-cases --event-types=OBJECT_FINALIZE \
  --object-prefix=review-notices/ --project=BUCKET_PROJECT_ID
```

The notifications are set per bucket, so this company runs the pair on each of its two buckets. Alerts then require a subscription on the topic for a ticketing or on-call tool.